`input.questions` is the array that a TypeScript handler for `AskUserQuestion`, Claude's clarifying-question tool in the Claude Agent SDK, loops over. Each entry has a `header`, the `question` text, an `options` list and a `multiSelect` flag. Every option has a `label` and a `description`. Replies are collected in a `Record<string, string>` and stored as `answers[q.question]`, so the question text is the key.

```typescript
const answers: Record<string, string> = {};

for (const q of input.questions) {
  console.log(`\n${q.header}: ${q.question}`);
  q.options.forEach((opt: any, i: number) => {
    console.log(`  ${i + 1}. ${opt.label} - ${opt.description}`);
  });
  // after reading the reply: answers[q.question] = ...
}
```